**No round trip to skip, so nothing to gain**

Airline, retail and telecom tasks in τ²-bench involve one or two sequential tool calls per turn. Moving those calls into code cost roughly 8 percent more and left scores where they were, in an internal Anthropic evaluation on a production Claude model. A script cannot bypass the model when the next call hinges on Claude's reasoning about the last result. Workflows of that strictly sequential kind are therefore a weak fit for programmatic tool calling, the Claude API feature that uses code execution `code_execution_20260120` or later.